Priya builds an assistant for a freight company whose internal systems offer several hundred functions. She pastes every definition into each request, and her context window fills before the work begins. The Claude Cookbook recipe "Tool search with embeddings" (published November 24, 2025) fits her case. It uses the Python SDK, `claude-sonnet-5-5` and the beta header `anthropic-beta: advanced-tool-use-2025-11-20`. Its intended flow has five steps:

1. Claude starts with only `tool_search`, a tool for finding other tools.
2. When Claude calls it, the application runs semantic search and returns the matching tools.
3. Claude can use those tools immediately.
4. The application executes each discovered tool that Claude calls.
5. The loop continues until Claude has a final answer.

Priya should note one mismatch: the sample code sends the whole tool library alongside `tool_search` on every request, unlike step 1.